A QA tester at a webinar startup hears that the hosting team has changed the server headers to improve video in the embedded Zoom player. He wants to confirm from his own browser that the change took effect before signing off.

What he is testing for is SharedArrayBuffer, which the Zoom Meeting SDK for Web needs for features such as 720p/1080p video. The zoom-meeting-sdk-web skill in the Zoom plugin of Anthropic's knowledge-work-plugins repository gives two browser checks. The first tests `typeof SharedArrayBuffer === 'function'`, and a false result means HD features will be limited. The alternative reads `window.crossOriginIsolated` to check cross-origin isolation. He can run both on the meeting page:

```javascript
if (typeof SharedArrayBuffer === 'function') {
  console.log('SharedArrayBuffer enabled!');
} else {
  console.warn('HD features will be limited');
}

// Or check cross-origin isolation
console.log('Cross-origin isolated:', window.crossOriginIsolated);
```